After each tuning run on a Claude-powered spreadsheet-formula explainer, a developer types a recap for his manager. He also keeps a separate note defining "clarity," since people forget how that score is meant.

Both documents have a place in the default working directory of an eval hill-climbing loop, the process of improving an app round by round against a fixed eval. The recap is `narrative.md`, a running executive summary authored by the model. It is rewritten after every round and receives a final version when the loop ends, so he can stop typing his own. The definitions belong in `metrics.md`, a free-text rubric in markdown that says what each metric means. The full report viewer renders that rubric. Both files sit at the top level of `.claude/hillclimb/<flow>/`.